**How does Claude get the research, model numbers and charts into the final report in the initiating-coverage skill? Is it copying and pasting?**

Manual copy and paste is ruled out in Task 5 (Report Assembly) of this skill from Anthropic's equity-research plugin. Claude uses the Read tool for the two .md files: the Task 1 research and the Task 3 valuation analysis. It opens the financial model .xlsx, which is Task 2's file with Task 3's tabs, using the XLSX skill. The DOCX skill inserts the Task 4 .png charts and saves the output as `[Company]_Initiation_Report_[Date].docx`. The skill's stated reason is that this approach is efficient, reproducible, and keeps data flowing correctly from source files to the final report.